With a dollar figure already built as a Rust value, the developer of a tide-chart app for sailors wonders what to hand to the session so that the figure acts as a ceiling on spending.

One wrapper sits between the money and the session. In the Anthropic Rust SDK for Claude Managed Agents (beta), a `BetaMonetaryAmount` holds a string of cents and a currency such as `BetaCurrency::Usd`. `BetaManagedAgentsBudget::limit(cap)` turns that amount into the budget value that the `.budget(...)` method of `SessionCreateParams` accepts.

```rust
let cap = BetaMonetaryAmount::builder().amount("500").currency(BetaCurrency::Usd).build(); // $5.00
let budget = BetaManagedAgentsBudget::limit(cap);
let params = SessionCreateParams::builder()
    .agent(&agent_id)
    .environment_id(&environment_id)
    .build()
    .budget(budget);
```

These `params` then go to `client.beta().sessions().create(params)`. Creation is the only chance to supply the budget, since an existing session can't have one added.